Threshold compaction, the automatic summarizing of older Claude context at a token threshold, is available on seven platforms, each in beta:

- Claude API
- Amazon Bedrock
- Amazon Bedrock (bedrock-runtime)
- Claude Platform on AWS
- Claude Models on Google Cloud (Anthropic managed)
- Claude Models on Google Cloud (Google managed)
- Microsoft Foundry